An agent that reorders café supplies through a wholesaler's website fails a third of its eval cases. The transcripts mention `step_4.png` and `order.csv`, but a filename can't tell its developer whether Claude clicked the wrong button or filled the cart incorrectly.

For Claude API apps tuned with `/claude-api hillclimb`, a human reviewing a case should see the content of any visual or structured artifact, not only its name. That covers input images or PDFs, computer-use screenshots, generated HTML, SVG or plots, and files the model wrote.

The runner makes them viewable through `attachments` lists: inputs on the case's `results.jsonl` row, outputs on the trace turn that produced them, each with a `ref` path relative to the flow root. The full viewer renders supported kinds in its Transcripts tab and offers others as downloads. With the lite report, the reviewer opens each referenced path.